**One process for all sessions: a sign of an experimental worker**

Every session's tools executing in a single process that also holds the environment key is a setup suited only to trying things out on a self-hosted Claude Managed Agents server. A second limitation is easy to miss, because the client is never told about it: repositories attached to a session don't get cloned, and the session simply runs without them. Both traits describe the local worker started with `ant beta:worker poll`.